**Who is behind the traffic numbers?**

Priya runs marketing for a firm that sells warehouse shelving. Her analytics show a steady stream of visits, but she wants to know which businesses those visits come from and whether any resemble the customers she hopes to win.

Leadfeeder addresses that question. It is a connector, a service that links to Claude, listed in the Claude marketplace on claude.com under the tagline "Find, enrich, and act on the companies on your site". Its listing says that it shows two things: which companies are visiting a user's website, and how well each one matches the user's ideal customer. Those are the two gaps in Priya's traffic report. To set it up, she opens the Leadfeeder listing, chooses "Add to Claude", and signs in with her own Leadfeeder account.